# Planning an overnight benchmark of Claude with existing OpenAI scripts

Before 400 summarization prompts are queued against Claude through Anthropic's OpenAI SDK compatibility layer, four planning questions need answers. The layer lets an official OpenAI SDK reach the Claude API and is intended mainly for this kind of model comparison.

**How many calls will there be?** The script asks for three summaries per prompt with `n=3`. The layer permits only `n=1` and returns a 400 error for anything else. Three summaries for each of 400 prompts therefore means 1,200 requests.

**Which limits govern them?** Traffic through the layer falls under Anthropic's standard rate limits for the `/v1/messages` endpoint. Pace the 1,200 requests against those limits.

**Which measurements survive?** The script fixes `seed` and scores confidence from `logprobs` and `top_logprobs`. All three fields are ignored, so those columns need another method or removal. The penalty sweep is pointless too, because `presence_penalty`, `frequency_penalty` and `logit_bias` do nothing here. Run labels belong in your own logs, since `metadata`, `user` and `store` are ignored, along with `service_tier`, `prediction`, `audio` and `modalities`.

**Is the prompt a fair one?** A prompt that has been adjusted extensively is likely tuned to OpenAI in particular, and this bears on output quality. Anthropic suggests reworking it for Claude with the Prompting best practices guide.

| Item | Original script | Revised plan |
| --- | --- | --- |
| Completions | `n=3` | Three separate calls |
| Confidence score | `logprobs` | Dropped |
| Run tag | `metadata` | Local log |
| Prompt | OpenAI-tuned | Reworked for Claude |